**Questions and answers: reviewing a manufacturer's data pack**

The answers below follow the datapack-builder skill, part of the investment-banking plugin in Anthropic's financial-services GitHub repository, which builds standardized Excel data packs of company financials.

**Which operating metrics should the workbook contain?**
For Manufacturing/Industrial companies, the skill captures production capacity, capacity utilization %, units produced by product line, inventory turns, gross margin by product line, and order backlog.

**Should units produced carry a dollar sign?**
No. Units and capacity are numbers without $. Utilization is shown as a percentage, while revenue and costs use currency format.

**Suppose the factory is leased from the owner at an above-market rent. What happens to that cost?**
It is a related party adjustment to EBITDA (earnings before interest, taxes, depreciation and amortization). Above-market expenses paid to related parties, including rent and management fees, are brought to market rates. The change needs supporting documentation and a documented comparison with market rates. Any personal expenses run through the business are removed as well.

**Can a total be typed in by hand if it is correct?**
No. The skill's data accuracy checks direct Claude to verify that all calculations are formula-based with no hardcoded values, and that subtotals and totals are mathematically right.

**How is the origin of the numbers confirmed?**
Every number has to trace back to where it came from. Claude checks spot samples and cites the documents, URLs or servers.

**Which visible defects fail the accuracy checks?**
A year displayed with a comma, such as 2,024 in place of 2024, fails. So does any formula error: #REF!, #VALUE!, #DIV/0! or #N/A.